In a HIPAA-enabled organization, the header `thinking-display-titles-2026-12-01` is enough to make a Claude Messages API request fail with a 400 error. Changing the display value alone doesn't fix it, because every request that sends the header is rejected. Both steps are needed: remove the header, and choose a `display` value that isn't `"titles"`. The cause is that thinking titles, the beta status-line feature, fall outside HIPAA readiness eligibility.